Tines is a workflow orchestration and automation platform for security and IT teams. According to Anthropic's guide "Building Effective AI Agents," it built agentic workflow systems with Claude in which agents dynamically handle workflow logic during execution. The guide said these agents collapsed complex multi-step security operations into single-agent operations, a change corresponding to a 100x time-to-value improvement.